Who spoke, when, and what they said are separate fields on every message that the Claude Compliance API returns for a Claude Enterprise chat. The speaker is `role` (`user` or `assistant`), the time is `created_at`, and the words are in `content` blocks such as `{"type": "text", "text": "..."}`. An `id` such as `claude_chat_msg_...` identifies the message. Before looping over `files`, `generated_files` or `artifacts`, check for `null`, since each of these arrays can have that value. The messages together form `chat_messages` in the response of `GET /v1/compliance/apps/chats/{chat_id}/messages` (Get chat messages).